**Q: Can I point Anthropic's example Python event loop for Claude Managed Agents async tools at a session another service created, and run several turns in parallel?**

No on both counts. That loop, which sends a `user.message`, reads the history and stream, tracks handled event IDs in memory, and starts custom tools and approvals in threads, is meant for one turn at a time and only for a session that the same process created.

A further limit applies to sessions with subagents, whose waiting calls reach the session stream. After a reconnect, the loop can start a call whose subagent thread has already terminated. To drop such calls, extend your handler so that it also tracks `session.thread_status_terminated` events.